**Which role goes in the migration grant setting, the migrator or the app?**

*Our DBA gave schema migrations their own database role, and the self-hosted Claude Managed Agents servers connect as a different one. I see a "grant to" option and assumed it takes the migration role's name.*

It takes the other one: the role that your servers use. With a separate role for migrations, the servers need privileges on new tables in order to start, so the setting names the servers' role.

The setting's name and location depend on how you deploy:

* **Kubernetes:** `migrate.grantTo` in the server values file.
* **Docker Compose:** `store.migrate_grant_to` in `compose.config.yaml`.

This step belongs to every upgrade. Set the value in the new release's file each time.